A QA engineer reading an autonomous coding agent's logs notices that it keeps failing to update its test-status file with a one-line shell command. She wonders whether something is broken.

In Anthropic's archived riv2025-long-horizon-coding-agent-demo repository, built for the AWS re:Invent 2025 demo, this is intentional. The security layer blocks any bash command that touches `tests.json` through `sed`, `awk`, `jq`, `python3`, redirection or similar means. The agent has to change `tests.json` with the Edit tool and screenshot verification, so it cannot "just fix" the JSON from the shell.

She should read those denials as the system working as designed. Hook denials come from `_deny_response()` in `src/security.py`, which returns a structured dict that the SDK shows the agent as an error message, letting it try a different approach.